A task begun in a Claude chat may need to be continued by a colleague or by a different AI tool. One plugin in the Claude marketplace addresses that transfer with notes: each note holds the full context, and so, its listing says, the handoff loses nothing. The plugin is Jetpost, and the capability is titled "Hand off work."